**Knowing how full a conversation is**

Sofia, a bioinformatics researcher, has been working on an analysis pipeline with Claude all morning. She wonders how much room the conversation has left and can't find a gauge anywhere in VS Code.

The Claude Code VS Code extension has a context indicator in the prompt box, which shows how much of the context window she has used. By default it appears only once more than half is used, so with default behavior its absence means she hasn't passed that point.

A filling conversation needs no action from her, because it compacts automatically when it needs room. If she prefers to compact sooner, for example before starting the next stage of the pipeline, she types this in the prompt box:

```text
/compact
```